Does a crossword-clue generator get any better when the model works harder? Its maker has no idea, having only ever run one setting on an older Claude model, and his existing logs can't show it. He assumes the answer requires testing the new models at every level.

A smaller experiment suffices. Effort sensitivity is the third signal of the round-0 diagnostic in an eval-driven Claude API cost search. It is measured with one or two cheap cells on the old model at a different effort level, before any money goes to the model × effort grid. The other two signals, output-token share and turns per task, come from baseline transcripts.

These cells also supply the low-effort texture or effort ratio for projecting tier costs. Changing top-level effort on the Messages API can invalidate the prompt cache, so he re-checks that `cache_read_input_tokens` is nonzero.